In the JSON body that Claude Managed Agents POSTs to a webhook endpoint, the outermost `id` serves as the deduplication key. The value starts with `whe_` and names the event, meaning the state change being reported. It does not name one attempt to deliver that event, so every retry of the event repeats it unchanged. A Python Flask handler can remember the IDs it has processed and skip repeats after `client.beta.webhooks.unwrap()` from the Anthropic SDK verifies the signature and returns the parsed event:

```python
event = client.beta.webhooks.unwrap(
    request.get_data(as_text=True),
    headers=dict(request.headers),
)
if event.id in seen_event_ids:
    return "", 204
seen_event_ids.add(event.id)
```